**Q: I assumed Anthropic profiles were only for Workload Identity Federation. I've never set up federation, so a profile can't be what Claude Code is using, right?**

It still could be. Federation is just one of the two auth modes that Claude Code accepts in a profile, which is a named credential configuration file:

* `oidc_federation` is the mode of a profile that was configured for Workload Identity Federation (WIF).
* `user_oauth` is the mode you get by running `ant auth login`, or by signing in to a Claude Console account without an API key.

If you ever used the `ant` CLI login or that keyless Console sign-in, you have a `user_oauth` profile even though you never touched federation.